A parent-level `read:analytics` key extends the Usage and Cost Analytics API (beta) across an organization hierarchy. When the key was created at the parent organization level, reports on Claude token usage and cost can span that parent's child organizations. Two properties matter for this kind of report: the key's scope is `read:analytics`, and the place where it was created is the parent organization.